**Request middleware and `RequestOptions` in the Anthropic PHP SDK**

Request middleware was added to the client of the Anthropic PHP SDK (`anthropics/anthropic-sdk-php`) in version 0.30.0, released on 2026-06-18. Version 0.35.0, dated 2026-07-01, extended it so that the `RequestOptions` belonging to the attempt could be passed to the middleware. Passing those options was introduced as optional.